# Code review: moving a weather agent to the TypeScript tool runner

**Change under review:** a hand-written tool-use loop is replaced by the tool runner, a beta feature of the Claude SDKs. `client` is the existing SDK client, and `getWeather` is the lookup function the old loop called.

```typescript
import { betaZodTool } from "@anthropic-ai/sdk/helpers/beta/zod";
import { z } from "zod";

const weatherTool = betaZodTool({
  name: "get_weather",
  description: "Get today's current weather for a city.",
  inputSchema: z.object({
    city: z.string().describe("The city to check"),
  }),
  run: async ({ city }) => getWeather(city),
});

const runner = client.beta.messages.toolRunner({
  model: "claude-sonnet-5",
  max_tokens: 1024,
  messages: [{ role: "user", content: "What's the weather in Denver today?" }],
  tools: [weatherTool],
});

const finalMessage = await runner;
for (const block of finalMessage.content) {
  if (block.type === "text") console.log(block.text);
}
```

**Deleted plumbing.** The `while` loop, the stop reason switch and the code that pushed tool results into `messages` are all gone. Removing them is correct, because the runner performs each of those jobs internally.

**Schema.** The handwritten JSON schema has become a short schema in Zod, a TypeScript library for declaring and validating the shape of data. It does double duty: it describes the tool's input and validates the input Claude sends. `betaZodTool()` needs Zod 3.25.0 or later, which a fresh `npm install zod` provides.

**Execution.** The `run` function holds the code that executes when Claude calls `get_weather`. It wraps the same `getWeather` that the manual loop invoked, so the lookup logic was not rewritten.

**Result.** `await runner` yields the final assistant message, available after every tool call and tool result has settled, so printing its text blocks shows the finished answer.

**Verdict:** approved, noting that the tool runner is in beta.